**What snapshot of the browser is an approval actually judged against? I'd like to understand the timing before I trust it.**

The basis is the last state report your driver produced. In the beta browser toolset of the Claude SDKs, that report comes from the `_browser_state` method in Python and from the `browserState` option in TypeScript.

There's a window between that report and the moment the call executes, and the page is free to change inside it. The SDK performs no fresh check of the page before running an approved call. An approval therefore reflects the browser as it was last reported, which may differ from the page the call ends up acting on.